**Running Claude apps gateway with Docker Compose**

Claude apps gateway runs under Docker Compose from a container image you build around the Claude Code `claude` binary; substitute your own registry and tag. The service mounts `gateway.yaml` read-only, publishes port 8080 and starts after Postgres is healthy. The three AWS variables are for local testing only; in production, omit them and use an instance role.

```yaml
services:
  gateway:
    image: registry.example.com/claude-gateway:<version>
    ports: ["8080:8080"]
    volumes: ["./gateway.yaml:/etc/claude/gateway.yaml:ro"]
    environment:
      OIDC_CLIENT_SECRET: ${OIDC_CLIENT_SECRET}
      GATEWAY_JWT_SECRET: ${GATEWAY_JWT_SECRET}
      GATEWAY_POSTGRES_URL: postgres://gw:pw@postgres/gateway
      AWS_ACCESS_KEY_ID: ${AWS_ACCESS_KEY_ID}
      AWS_SECRET_ACCESS_KEY: ${AWS_SECRET_ACCESS_KEY}
      AWS_SESSION_TOKEN: ${AWS_SESSION_TOKEN}
    depends_on:
      postgres:
        condition: service_healthy
  postgres:
    image: postgres:16-alpine
    environment: { POSTGRES_USER: gw, POSTGRES_PASSWORD: pw, POSTGRES_DB: gateway }
    healthcheck:
      test: ["CMD-SHELL", "pg_isready -U gw"]
      interval: 5s
    volumes: ["pgdata:/var/lib/postgresql/data"]
volumes: { pgdata: }
```